**Which fields come back from the MongoDB search builders**

Documents returned by the vector, full-text and hybrid searches in the Claude Cookbook's MongoDB Atlas recipe for Claude Managed Agents contain the configured fields (`PROJECT_FIELDS`) and no `_id`. Only hybrid results carry an extra `score` field, defined as `{"$meta": "score"}`. One shared Python helper that builds a `$project` stage, `_project_stage`, is responsible for all of this, and the builders call it in two ways:

```python
_project_stage()                  # build_vector_pipeline, build_lexical_pipeline
_project_stage(with_score=True)   # build_rank_fusion_pipeline
```